**Keeping an asset map up to date means buying some big platform, doesn't it?**

Not according to Anthropic's Michael Moore, who writes in "Seven security projects for defenders to start now" (December 2026) that you don't need to build or buy a complex system. An agent can create the estate map, a complete map of your assets, and store it on infrastructure you already have, such as a cloud object store, a git repository, or a database. Agents can keep it current by reconciling data from cloud accounts, identity providers, endpoint detection and response (EDR), network scans, and code repositories, and by adding what investigations reveal. Moore advises keeping a versioned backup outside your core infrastructure. He also says to limit who and what can read the map, because it could show an attacker where to go next.